**Q: Last time I touched Anthropic's Bedrock SDK for TypeScript was early 2025, and I remember no API key option and no way to skip the local auth check. Has either been added?**

Both were added after that. Version 0.22.0 (2025-05-15) of `@anthropic-ai/bedrock-sdk` added `skipAuth` on the Bedrock client, which bypasses local auth requirements. Later, version 0.27.0 (2026-04-01) added support for API keys in the Bedrock SDK. The two are distinct features from releases almost a year apart: `skipAuth` dates from 0.22.0, while API key support dates from 0.27.0. An installation from early 2025 predates both of them.